**Comparison: data work at a monday.com customer and at monday.com itself**

Anthropic's August 20, 2026 article on monday.com's agent-first platform discusses data from two positions: that of Cooke, a seafood company using Claude with monday, and that of monday.com as the platform's builder.

| | Cooke (customer) | monday.com (platform builder) |
|---|---|---|
| Concern | Keeping contract lifecycle workflows accurate | Supporting agents that operate across an organization |
| Action | Has Claude automate reporting and data prep | Invested in monday DB alongside the agent layer |
| Scale | 130 contracts | Enterprise scale |

On the customer side, the contract upkeep that Claude now automates at Cooke used to be tedious and manual. Patti Stevens, Cooke's director of strategy, says that monday and Claude together help the company read team capacity and make smarter allocation calls. Her summary of the difference: "Monday used to be a platform we had to update. Now we operate from it."

On the platform side, one of the five lessons monday's team drew from its rebuild is that capability needs infrastructure to match. According to the team, agents perform at a different level when they are grounded in three things: live project data, team history, and structured workflows. The team adds that at enterprise scale the backend has to hold. The investment in monday DB followed this reasoning, with the aim of letting monday's data infrastructure support the volume, speed, and complexity of agents working throughout an organization.